**Skipping optional dependencies can remove the bundled CLI**

Installing `@anthropic-ai/claude-agent-sdk` with optional dependencies skipped is the usual way the TypeScript Claude Agent SDK ends up without its bundled platform package. A reinstall that keeps optional dependencies addresses it, and setting `pathToClaudeCodeExecutable` to a native Claude Code install is the alternative. The message for the missing package reads `Native CLI binary for <platform>-<arch> not found`. Check how the app was built first, since a single-file executable produced by `bun build --compile` shows those same words for another reason and calls for its own fix.